**Design note: one MCP server for modern and legacy clients**

*Goal.* Our Model Context Protocol (MCP) server has to serve two groups. Modern clients use revision `2026-07-28` or later and put version, identity and capabilities in the `_meta` field of each request. Legacy clients use `2025-11-25` or earlier and establish a session with `initialize`. A server that supports both is called dual-era.

*Deployment.* We run a single server. Revision `2026-07-28` says that a dual-era server MAY serve both eras concurrently on the same endpoint or process, so we do not split traffic between two deployments.

*Dispatch rule.* The way the client opens decides how the server behaves:

- A request with modern per-request `_meta` is handled statelessly, following revision `2026-07-28`.
- An `initialize` request switches on legacy semantics, as the negotiated legacy protocol version defines them. The scope is the stdio process on stdio and the session on HTTP.

*Modern clients.* We implement `server/discover`, which servers MUST provide, but we cannot count on receiving it, because calling it is optional for the client. When a request names a version that we do not support, we return `UnsupportedProtocolVersionError` with the versions that we do support. The client retries with a version that both sides accept, and we serve it statelessly according to that version.

*Legacy clients.* We answer `initialize` and serve the client by the rules of the legacy revision agreed in the handshake.

*Not covered.* A legacy client talking to a legacy-only server works under the legacy revision. The `2026-07-28` versioning rules treat that pairing as out of scope, and so does this note.